Before a quarterly planning meeting, the owner of an online furniture shop wants to look over her website, read the latest reports and decide what to publish next. She wonders whether one tool in Claude can help with all of it. The marketplace listing for the GrowthX plugin, titled "GrowthX for Claude", names these tasks directly: plan the strategy, analyze the site and read reports. It also lists one upkeep task, which is to keep the Context current. Context is the listing's own capitalized term. By the listing's account, all four tasks are carried out through the GrowthX connector. The plugin's page is claude.com/marketplace/plugins/growthx, and it presents these uses alongside writing and editing briefs and articles.